**I thought `ant beta:worker poll --on-work` exported everything my container needs, but `ANTHROPIC_WORK_SECRET` is empty in my spawn script. Where does it come from?**

The `ant` CLI doesn't set that variable. For a self-hosted Claude Managed Agents environment, `--on-work` invokes your script once for each claimed work item and delivers the item as JSON on stdin. The per-session secret is in its `secret` field, so extract it, export it and forward it:

```bash
#!/bin/bash
ANTHROPIC_WORK_SECRET="$(jq -r '.secret // empty')"
export ANTHROPIC_WORK_SECRET
exec docker run --rm \
  -e ANTHROPIC_SESSION_ID -e ANTHROPIC_WORK_ID -e ANTHROPIC_ENVIRONMENT_ID \
  -e ANTHROPIC_BASE_URL -e ANTHROPIC_WORK_SECRET \
  my-sdk-worker-image
```

Here `my-sdk-worker-image` is your image built around the SDK's `EnvironmentWorker`. Pass the secret only into the sandbox serving that session, and never log it.